**I cover a handful of companies in one sector and want to work out which is the best buy. How do I start that in Claude?**

Use Claude's competitive analysis presentation workflow, which compares companies within a sector to find the most attractive investment opportunity. It applies to any sector where comparable metrics exist. With S&P Global enabled (a separate subscription or API key may be required), retrieve a peer snapshot:

```
Using S&P Global, retrieve market cap, P/E ratios, revenue growth, and EBITDA margins for these 3 SaaS companies: CRM, NOW, and DOCU for the last fiscal year.
```

Then add trend data:

```
Also get their quarterly revenue for the last 8 quarters to analyze growth consistency.
```

The quarterly figures help separate sustainable growth from temporary momentum.